Anthropic's Claude API skill supplies Claude with up-to-date reference material for building on two products, the Messages API and Claude Managed Agents, across eight languages. It is an open-source Agent Skill that was released on April 29, 2026. At release it was distributed in two ways: bundled with Claude Code, and published in the Anthropic skills repository at github.com/anthropics/skills under `skills/claude-api`.